Type hints on every Python function signature are required by the sample style guide in Anthropic's standard Claude Code plugin example:

```python
def calculate_average(numbers: list[float]) -> float:
    return sum(numbers) / len(numbers)
```

Its other Python rule puts standard library imports first, third-party second and local last. Three further languages are handed off to separate files: `references/go-style.md` for Go, `references/rust-style.md` for Rust and `references/ruby-style.md` for Ruby. The guide is `references/style-guide.md` of the `code-standards` skill in `code-quality`, from plugin-dev in anthropics/claude-plugins-official.